GetMemoryStore, UpdateMemoryStore and DeleteMemoryStore act on a single memory store in Claude Managed Agents (beta). A memory store is workspace-scoped memory that persists across sessions. The three operations share one path and differ by HTTP method: the first returns the store's details, the second updates the store, and the third deletes it. All of them use the beta header `agent-memory-2026-07-22`.

```http
GET    /v1/memory_stores/{memory_store_id}
POST   /v1/memory_stores/{memory_store_id}
DELETE /v1/memory_stores/{memory_store_id}
```